**Q: Closed NCRs drop out of the open counts but can still be seen on the claude-for-manufacturing Quality Register page, yes?**

That's right. When a row's `status` is `closed`, the Quality Register page in the claude-for-manufacturing plugin leaves it out of every open count. The row still appears, in the collapsed closed section, together with its `closed_at` value. Each row stands for one nonconformance report (NCR), and the quality register record contract defines `closed_at` as a timestamp with zone for when the user said to close the NCR. The `ncr-writeup` skill writes that field, and it is required once `status` is `closed`.